# Anatomy of a member call in the Claude computer toolset

One `{"type": "computer_toolset_20260801"}` entry in `tools` gives Claude 17 member tools, such as `screenshot`, `left_click`, `type` and `zoom`. Your application executes the calls. Each call arrives as a `tool_use` block:

```json
{
  "type": "tool_use",
  "id": "toolu_01A9r5kQm2LxWc7vT3nZ4bJs",
  "name": "left_click",
  "toolset_name": "computer",
  "input": { "coordinate": [500, 300] }
}
```

**`name` and `toolset_name`.** Together these two fields select the handler. Under the earlier beta tool `computer_20251124`, the same click had `"name": "computer"` and `"input": { "action": "left_click", "coordinate": [500, 300] }`. The toolset removes `action` from the input, so code that switches on `input.action` finds nothing there.

**`input`.** Apart from `action`, the fields are unchanged from the earlier versions. The `key` member also accepts an optional `repeat` count between 1 and 100. If the handler skips fields it doesn't recognize, a request with a `repeat` of 20 produces a single key press, so the handler has to read and apply the count.

**Neighbouring blocks.** A response can hold several `tool_use` blocks, called a batch action. Read all of them, not just the first, and run them one after another. At the first failure, stop executing and answer each remaining block with this exact text:

```
Not executed: an earlier computer action in this turn failed.
```

If the loop can't handle batches yet, the tool parameters can limit Claude to one action per turn.

**The reply.** Each `tool_result` answering a member call repeats `"toolset_name": "computer"`. Its content is restricted to `text` and `image`.